The systems team at a chip design company prepares its Linux servers from a fixed image. The lead administrator wants to place every program on those machines herself, and she doesn't want a desktop app to install its own when developers connect over SSH.

For a third-party (3P) deployment of Claude Desktop, the fit is `sshHostProgramsPreinstalled`, a beta setting that Claude Desktop v18.19841.1 (2026-12-01) added. With it, the app runs the programs that it would install on a Linux SSH host only from a root-owned folder that the administrator fills. She sets it by device management.

The setting adds a step to her release routine. She has to fill the hosts for each release before devices update, or the updated devices can't connect.